If plan usage limits are being consumed while the credit balance in the Claude Console stays put, check how the runs authenticate. Being signed in with a Claude plan sends `claude -p` and Claude Agent SDK usage to that plan's limits. To spend the monthly API credits from a Max, Ultra, or Team plan instead, run them yourself with an API key from the linked Console organization.